Superhuman Mail's plugin for Claude supports a range of email and calendar tasks, all done from Claude. Its marketplace listing says users can search their inboxes and calendars, draft replies, check Read Statuses, send email and schedule events. They can also get reminders to follow up, add reusable Snippets, and comment on emails with their team.